The founder of a small coaching app needs a few Zoom permissions for the product to work and would like a few more that customers are free to decline. Zoom's granular scopes, its fine-grained OAuth permissions, allow this: the zoom-oauth skill in the Zoom plugin notes that they can be marked optional, and users then choose whether to grant them. The skill shows two request styles. Basic authorization uses the defaults from the build flow:

```
https://zoom.us/oauth/authorize?response_type=code&client_id={CLIENT_ID}&redirect_uri={REDIRECT_URI}
```

Advanced authorization sets custom scopes for each request:

```
https://zoom.us/oauth/authorize?client_id={CLIENT_ID}&response_type=code&redirect_uri={REDIRECT_URI}&scope={required_scopes}&optional_scope={optional_scopes}
```

For per-request control, the founder puts the essential permissions in `scope` and the ones customers may decline in `optional_scope`.